**AgentCore Runtime ARN as a session's environment ID**

The ARN (Amazon Resource Name) of an Amazon Bedrock AgentCore Runtime, or of one of its endpoints, is the value that makes a session's tools run in your own AWS account. In Claude Managed Agents on Amazon Bedrock (beta), you pass it as `environment_id` when you create the session, so the sandbox is chosen session by session. Amazon Bedrock has no environments API for Claude Managed Agents, and the environment ID is an ARN that selects the sandbox.